A localization manager evaluating vendors distrusts accuracy claims until she learns who did the measuring and how. For Reversia, a Shopify translation platform built on Claude, the reported figure is 99% translation accuracy. Reversia validates its output by having independent, native-speaking translation professionals audit batches of merchant content across multiple language pairs. Across those audits, accuracy has consistently landed at 99%, according to Anthropic's case study of Reversia. The manager can therefore note three things about the number: the reviewers were human professionals who speak the languages natively, they examined batches of merchant content, and the audits spanned more than one language pair. At the time of the case study, Claude Sonnet 4.6 was Reversia's primary translation model and Claude Haiku 4.5 ran a secondary quality check.